Access errors on the Claude Admin API's IP allowlist endpoints (beta) use three statuses. A 404 covers a missing beta header, an access token without `org:admin`, a credential that doesn't match the organization type, an individual Claude Console account, or an organization that can't use the endpoints. A 401 covers a credential that is missing, invalid, scoped to a workspace, or created for a parent organization and not in one of its organizations. A plain 403 means an Enterprise Admin API key lacks the scope or the linked account's role can't manage the allowlist.